If an instruction written for Claude Platform says to use a workspace where Enterprise Frontier Safeguards (EFS) is turned on, a company serving Claude to its customers through Amazon Bedrock needs the Bedrock counterpart. That counterpart isolates one end customer, has the storage bucket and key saved on it, and is named in every EFS request together with its linked user profile. It is the end customer's Bedrock project.